Visitors to a small vineyard's tasting-room tablet arrive twenty or thirty minutes apart. The tablet's wine guide loads its long catalog prompt ahead of time at opening, yet most guests still get a slow first answer.

The opening call is a Claude API cache pre-warm, a `max_tokens: 0` request that writes the prompt cache without generating a reply. Pre-warming gives the entry no extra life: the normal time-to-live (TTL) applies to it. With the default cache, the warm-up has to be repeated at least every 5 minutes when no real requests arrive in that time, so a gap of twenty minutes outlasts the entry.

The developer can schedule the same `max_tokens: 0` request just under the TTL, or move to the 1-hour TTL (`ttl: "1h"`). No scheduled re-warm is needed where real requests come more often than every 5 minutes, since they keep the cache warm themselves.